**Can this model's requests go on the customer's bill?**

To know whether a Claude API request can be charged to an approving customer's organization, compare its model ID with the supported set. The IDs numbered 4 are `claude-opus-4-8`, `claude-opus-4-7`, `claude-opus-4-6`, `claude-sonnet-4-6`, `claude-opus-4-5-20251101` and `claude-haiku-4-5-20251001`. Those numbered 5 are `claude-fable-5-2`, `claude-mythos-5-2`, `claude-fable-5-1`, `claude-mythos-5-1`, `claude-fable-5`, `claude-mythos-5`, `claude-opus-5-6`, `claude-opus-5-5`, `claude-opus-5`, `claude-sonnet-5-6`, `claude-sonnet-5-5`, `claude-sonnet-5` and `claude-haiku-5-5`. One more, `claude-mythos-preview`, completes the models that the Linked billing beta supports.